**Four chores that need not be hand-coded**

Executing each tool Claude calls, looping until `stop_reason` is no longer `tool_use`, shaping the results for the next request, and retrying: a manual workflow on the Claude Messages API leaves these jobs to the developer. Unless the application uses async tools, all four can be handed to the SDK. The component that takes them on is the tool runner, which suits most tool use cases with much less code but has no async tool support.